Ubuntu users who sandbox Claude's shell commands in Claude Code have a resource specific to their distribution. It is kept on "Troubleshoot Bash sandboxing", the Claude Code docs page for diagnosing commands that fail once sandboxing is enabled, and it is an AppArmor profile for Ubuntu. Bash sandboxing itself is off until you turn it on. As on other Linux systems and WSL2, that means installing two packages first, then running `/sandbox` and picking a sandbox mode.